Messaging, users and analytics are the three areas of a customer engagement platform that one connector in the Claude marketplace on claude.com opens to AI agents. That connector is OneSignal, and the platform it reaches is OneSignal's own. The listing calls the offering agentic access, meaning that an AI agent works with the platform directly. It is delivered as a Model Context Protocol (MCP) server named the OneSignal MCP server.